**Q: Our org runs Claude Code through AWS Bedrock, so I figure Code Review charges will land on the AWS invoice, or else come out of the usage included in our plan. Which one is it?**

Neither. Code Review for Claude Code, the GitHub pull request reviewer for Team and Enterprise plans, is billed separately through usage credits, and it doesn't count against your plan's included usage.

The charges appear on your organization's Anthropic bill. That holds regardless of whether you use AWS Bedrock or Google Vertex AI for other Claude Code features. Billing is based on token usage, and each review averages $15–25.